**Q: Beyond the GDPR must-haves, what practical stuff does Anthropic's legal plugin check in a data processing agreement?**

Five things, listed as practical considerations in the Data Processing Agreement (DPA) checklist of the plugin's compliance-check skill. Liability provisions in the DPA should align with, or at least not conflict with, the main services agreement. The DPA's term should align with that agreement too. Processing locations should be specified and acceptable. Specific security standards or certifications, such as SOC 2 or ISO 27001, should be required. Insurance coverage for data processing activities should be adequate.

Missing locations also appear among the skill's common DPA issues. When none are specified, data could be processed anywhere, so the standard position is to require disclosure of processing locations. The skill does not provide legal advice.